**Checking which tiers served a key during September 1–7 (Python)**

For a Claude Console organization, a table of service tier against token total shows how one key's week of traffic was served. You need a `wrkspc_...` ID and an `apikey_...` ID, available in the Claude Console or via List Workspaces and List API Keys. Pass them as filters to `usage.list` in the Usage and Cost Analytics API (beta). With no time bucket set, every tier gets a single whole-week row.

```python
import anthropic

client = anthropic.Anthropic()

by_tier = {
    row.group.service_tier: row.usage.total_tokens
    for row in client.beta.organization.analytics.usage.list(
        starting_at="2026-09-01T00:00:00Z",
        ending_at="2026-09-08T00:00:00Z",
        workspace_ids=["wrkspc_01JwQvzr7rXLA5AGx3HKfFUJ"],
        api_key_ids=["apikey_01Rj2N8SVvo6BePZj99NhmiT"],
        group_by=["service_tier"],
    )
}
print(by_tier)
```